**Five-minute tokens sound painful. Who is supposed to keep renewing them?**

spiffe-helper does that job. SPIRE's built-in lifetime for a JWT-SVID (the signed token your workload presents for Workload Identity Federation with the Claude API) is 5 minutes, short enough to need continuous rotation. The helper connects to the SPIRE Agent socket, fetches a JWT-SVID for the audience you configure, writes it to a file, and fetches a fresh one before the current token expires. For Anthropic, that audience is `https://api.anthropic.com`. Daemon mode is the default, so writing `daemon_mode = true` in `helper.conf` only states the default behavior explicitly.